**Q: A client's finance lead insists her company's organization exists, yet the Linked billing approval page doesn't offer it. How does the page decide what to offer?**

It goes by the browser's current sign-in. The approval page for Linked billing (the beta Claude Platform OAuth feature that bills your app's usage to a customer's Claude organization) is hosted on `auth.claude.com`. It takes whichever Claude account is signed in to that browser and offers only the Claude organizations of that account. If she is signed in with a personal account, her employer's organization won't be offered unless that account belongs to it. Ask her to check the account that the page displays and switch to her work account there.